Three jobs sit on the list of a developer at a bike-share operator: having Claude comment on code changes, produce usage summaries, and update the database structure. She cannot decide how tightly to script each one.

For Agent Skills on Claude Platform, the setting she is choosing is called the degree of freedom, meaning how specific the instructions in `SKILL.md` are. It should match how fragile the task is and how much it varies. There are three levels:

* **High freedom:** text-based instructions.
* **Medium freedom:** pseudocode or scripts with parameters.
* **Low freedom:** specific scripts with few or no parameters.

Code comments depend on context, so plain text fits. Usage summaries follow a preferred pattern with some variation, so a parameterized script fits. The database update is error-prone, so it gets one exact script.